A developer maintains a hiking-guide app that relies on App Attest in its Claude Platform workspace. One afternoon App Attest stops working, though nobody has shipped new code. The only recent change was made by an Organization Admin, who adjusted a setting on the Data retention page that morning.

The admin had turned off Anthropic Human Review, the process in which a small team of approved reviewers at Anthropic looks at what automated safety monitoring finds. App Attest doesn't work in a workspace where that review is off. A change to the setting can take up to 2 hours to apply, which can separate the symptom from its cause.

The app needs a workspace with Anthropic Human Review on. A workspace that uses Enterprise Frontier Safeguards can't fill that role, because such workspaces always have Anthropic Human Review off.